`multi-tenant-isolation` is a skill in the AWS Startups Solution Architecture plugin, listed in the Claude marketplace. It should be used when designing or fixing tenant isolation for a multi-tenant SaaS on AWS, that is, a software service in which multiple customers (tenants) share one system. The intended team has no dedicated security engineer and must make a cross-tenant leak structurally impossible.